**Q: We run Claude Code through Amazon Bedrock and host our code on Azure DevOps. Why won't `/ship` push my branch?**

Your combination of access method and code host is the reason. On gitlab.com, bitbucket.org, or Azure DevOps, Claude Code's `/ship` command doesn't push for you when you use any of these:

- a Claude API key
- a cloud provider, such as Amazon Bedrock
- a Claude apps gateway
- a HIPAA-ready organization

Amazon Bedrock is a cloud provider and Azure DevOps is one of the three affected hosts, so the limit applies to you. Such sessions can still get a review and a limited watch, meaning a reduced form of the work where Claude keeps checking the pull request.